**Q: A vendor hosts an MCP server with tools I'd like Claude to call. What's the least plumbing that gets me there from the Messages API?**

Use the MCP connector, a beta feature of the Claude Messages API. MCP is the Model Context Protocol, and normally your application would run an MCP client to talk to such a server. The connector removes that step: the Messages API connects to the remote server directly, so you have no MCP client to implement.

Check one condition with the vendor first. The server has to be publicly exposed through HTTP. A hosted server meets that condition if it is publicly exposed, while a local server that communicates over STDIO cannot be connected directly.